The deletion deadline for one Claude API feature is measured from last use: at most 1 hour later, its contents are deleted. Until then the conversation, system prompt and tools remain in memory under encryption with a server-managed key, and nothing goes to durable storage. These limits still do not make the feature HIPAA eligible or eligible for zero data retention (ZDR), in its Legacy form or its beta EFS form. The feature is message threads, used by sending `thread` to `/v1/messages`.